"AI-nization" is Rakuten's name for its strategy of weaving AI throughout its entire business operations. Anthropic's case study on Rakuten's use of Claude Code presents this strategy as a blueprint for enterprise transformation. In that account, Rakuten gives thousands of employees access to AI that can code autonomously and significantly augment engineers' capabilities, and by doing so it is creating an organization where technical barriers no longer limit innovation.